**How does Brightflag describe what it is? I saw the name in the Claude plugin marketplace and have never heard of it.**

In its listing in the Claude plugin marketplace, Brightflag calls itself "the intuitive, AI-powered Enterprise Legal Management platform that empowers corporate legal teams and outside counsel to unlock business growth." That wording is the company's own description of its product. It names two groups of users: the legal teams inside corporations and the outside counsel who work with them. The same listing offers a plugin that connects Claude to Brightflag, so that matter, vendor and spend data can be used from within Claude.